**Three services, two images: is there a separate image for MCP tunnel setup?**

No third image exists for it. The Docker Compose stack for a Claude Enterprise MCP tunnel has three services but only two image variables. The tunnel client gets one to itself:

```yaml
  tunnel-client:
    image: ${TUNNEL_CLIENT_IMAGE:?}
```

The proxy and the setup component share the other. To run setup from the shared image, the Compose file sets that service's entrypoint to `/setup` and places it under `profiles: ["setup"]`. So `setup` and `mcp-proxy` both resolve to `PROXY_IMAGE`.